**Oops, I forgot to attach a file when I created my Claude Managed Agents session. Do I have to start over with a new one?**

There's no need to. The session resources API in Claude Managed Agents (beta) adds files to a session that already exists. After uploading the file through the Files API, call this in Python:

```python
resource = client.beta.sessions.resources.add(
    session.id,
    type="file",
    file_id=file.id,
)
print(resource.id)  # "sesrsc_01ABC..."
```

The call returns a resource with an `id` of its own (`ID` in C# and Go), such as `sesrsc_01ABC...`. That resource ID is what you pass if you later delete the file from the session. You can also get it again by listing the session's resources.